**I'd guess a big company like Cox started employees on chat and added Claude Code later. Is that how the rollout went?**

It went the other way. Cox Communications did an enterprise rollout of Claude Code before it gave anyone access to Chat or to Cowork, the Claude product that offers agentic capabilities for non-technical knowledge work. Eric Pace, Cox's Head of AI, described what followed in Anthropic's June 25, 2026 Q&A. Many employees were already building their own agents on other platforms, he said, and when they learned Cox also had Claude Code, they rebuilt those workflows in it. They also started handing the hardest tasks off to richer environments that Claude could help them build.